Loose files are piling up for a developer improving a Claude-powered pet-sitting scheduler: answers in one CSV, scores in another, settings in her head. The `/claude-api hillclimb` workflow, which repeats a cycle of running an eval, changing the app and running it again, gives each kind of data a fixed home:

- `_state.json` holds loop state and report configuration.
- `results.jsonl` holds one row per case per rep (one repeated run of a case).
- `summary.json` is a per-variant header whose fields are all optional.
- `traces/<id>_rep<k>.json` holds the verbatim transcript of one rep of one case.

`_state.json` sits at the root of the working directory, and the other three live in `baseline/`, `v1/`, `v2/` and so on. The report generator reads this tree directly, so names must match exactly. The layout is the default for a fresh start; a layout from a prior eval is kept.